A medical monitor reviews a serious event. The same reaction appears in the drug's reference documents, but only in a milder form, and he must decide whether it counts as anticipated.

Under Anthropic's clinical-trial-protocol skill (healthcare plugin, repository anthropics/healthcare), an adverse event is expected if it is listed in the Investigator's Brochure, device labeling/IFU, Protocol Section 3.3 or FDA-approved labeling. It is unexpected if it is not listed, or if it has greater severity, greater frequency or a different body system than listed. His event is unexpected because it is more severe than the listing.

If it is also judged related to the intervention, it is a SUSAR, a Suspected Unexpected Serious Adverse Reaction, defined as Unexpected + Related + Serious. A SUSAR requires expedited FDA/IRB reporting. The drafted protocol also names the specific reference documents for that study.